Generated `*ServiceTest` methods in `anthropic-sdk-csharp`, Anthropic's official C# SDK, fall into three groups. A method that has a wrapper in a `*MultiClientTest` class runs against every client flavour, and its own `[Fact]` is removed. The wrapper carries these attributes:

```csharp
[Theory]
[AnthropicTestClients]
```

A method without a wrapper keeps `[Fact]` and runs once, against the default client. Methods marked `[Fact(Skip = …)]` are left as they are, because the mock can't serve those endpoints.